**Reference sheet: tools in the Triple Whale plugin for Claude**

The Triple Whale plugin is listed in the Claude marketplace on claude.com. It links Claude with Triple Whale so that people can analyze their real-time data and ask about their business, across every channel, in ordinary language. Its listing names ten tools, which can be sorted by the form of their names.

Five names begin with `get-`:

- `get-available-tables`
- `get-date-range`
- `get-shop-info`
- `get-summary-kpis`
- `get-table-schemas`

Two names mention SQL, the query language used with databases:

- `find-sql-examples`
- `run-sql`

The remaining three follow neither pattern:

- `explain-metric-change`
- `pixel-attribution`
- `search-knowledge-base`

Every name is written in lowercase with hyphens between the words. In the listing itself the ten appear in alphabetical order, starting with `explain-metric-change` and ending with `search-knowledge-base`.

Alongside the tool names, the listing makes a statement about the answers that Claude gives through the plugin. Each one, it says, is grounded in the user's Triple Whale data, and each is scoped to that user's store, timezone and currency. The listing gives the consequence as well: Claude works from the same source of truth that the user's team already trusts.